**Zoom Windows Meeting SDK: how do I create several breakout rooms in one go?**

Use `IBatchCreateBOHelper`, a Level 4 helper at the bottom of the SDK's object tree. You obtain it from the breakout room creator, `IBOCreator`, which only hosts get a valid pointer to. It works as a transaction: begin, add each room name to the list, then commit, and the commit creates all of the rooms at once. Note the differing capitalization of `BO` and `Bo` in the method names.

```cpp
IMeetingBOController* boCtrl = meetingService->GetMeetingBOController();
IBOCreator* creator = boCtrl->GetBOCreatorHelper();
IBatchCreateBOHelper* batch = creator->GetBatchCreateBOHelper();

batch->CreateBOTransactionBegin();
batch->AddNewBoToList(L"Room 1");
batch->AddNewBoToList(L"Room 2");
batch->AddNewBoToList(L"Room 3");
batch->CreateBoTransactionCommit();  // Creates all 3 at once
```